Marisol runs operations for a small chain of bakeries. She built a weekly sales dashboard with Claude, but her next round of work will happen in Perplexity, and she doesn't want to start over there. She wonders whether anything connects the two.

The Claude marketplace lists a plugin called Perplexity Computer for this purpose. Its listing describes it in one line: "Hand off Claude dashboards to Perplexity Computer and keep building on them." The plugin shares its name with the Perplexity product that receives the dashboard. Marisol gets it through the "Add to Claude" link on the plugin's marketplace page. Once she hands off her sales dashboard, Perplexity Computer rebuilds it in a new thread, and she can continue working on it in Perplexity.